Where do retained prompts and responses end up when a company serves Claude to its customers through Google Cloud? They can be stored in a Cloud Storage bucket in that company's own project, and the feature that does this is Enterprise Frontier Safeguards (EFS). A company in this position is called a platform, and the customers it serves are end customers. Batch prediction gets no EFS coverage. Google Cloud lists the feature's stage as Preview, which corresponds to beta.